**I returned "defer" from a PreToolUse hook in my terminal session expecting Claude to pause, but I got an ordinary permission flow. Isn't defer a general "hold on" switch?**

It isn't. In Claude Code, `"defer"` is meant for integrations that launch `claude -p` as a subprocess and read its JSON output, for instance an Agent SDK app or a custom UI. The calling process can pause Claude at a tool call, gather input through its own interface, and then resume from the same point. `AskUserQuestion` is the typical case, since Claude has a question and there's no terminal to answer in.

For a call in the main conversation of an interactive terminal session, a deferred call takes the normal permission flow instead, which matches what you saw.